An eight-section executive brief, holding per-rep coaching briefs and tailored sections for product, marketing, and go-to-market, comes together in roughly 15 minutes in a workflow Anthropic describes. The brief is written by a second Claude Code session from call summaries plus HubSpot, Linear, and internal call transcript data. Those summaries come from the first stage, where parallel subagents each distill external calls fetched by a custom Zoom MCP server, a connector the team built using Claude Code. This pipeline is the weekly revenue report at OpusClip, the AI video clipping company.